**Q: In a design review I said prompt caching and thinking are independent features on the Claude API, so we can tune them separately. Someone pushed back. Who's right?**

A: Your reviewer has the better case. Prompt caching and thinking interact on the Claude API, and there are documented rules for what invalidates the prompt cache when thinking is in use. Any design that combines the two should be checked against those rules, because something on that list will invalidate your cache. Anthropic's reference on thinking context and caching is where the invalidation rules are set out. The same reference covers which earlier thinking blocks each Claude model keeps and how thinking counts against the context window. If you use extended thinking, its own reference includes caching rules as well.